# Glossary: prompt constants in the Acme Insurance chatbot (Claude API, Python)

Each entry below is a Python string in `config.py`, the prompt file of Anthropic's example car insurance support chatbot, which calls Claude Opus 5.6 (`claude-opus-5-6`) through the Claude API.

**`IDENTITY`.** The role text for the system prompt. It names the assistant Eva and describes her job at Acme. It is not one of the pieces joined into the task prompt.

**`STATIC_GREETINGS_AND_GENERAL`, `STATIC_CAR_INSURANCE`, `STATIC_ELECTRIC_CAR_INSURANCE`.** Fixed knowledge about the company and its products. These three are the only constants whose text sits between `<static_context>` and `</static_context>`.

**`EXAMPLES`.** A single triple-quoted string holding five sample chats as ordinary text. The samples are not sent as individual API messages. Each opens with a numbered tag such as `<example 2>`, gives the customer's line after `H:` and the assistant's reply after `A:`, and closes with the matching tag, `</example 2>`. Numbering runs from 1 to 5.

**`ADDITIONAL_GUARDRAILS`.** The dos and don'ts for dealing with customers, material that a team might take from its brand guardrails or support policies. It has no tags at all: the sentence "Please adhere to the following guardrails:" is followed by a numbered list.

**`TASK_SPECIFIC_INSTRUCTIONS`.** The combined task prompt, built with `str.join` and one space between parts. General company information, car insurance and electric car insurance occupy the first three positions, the samples come fourth, and the rules close the string.

```python
TASK_SPECIFIC_INSTRUCTIONS = " ".join(
    [
        STATIC_GREETINGS_AND_GENERAL,
        STATIC_CAR_INSURANCE,
        STATIC_ELECTRIC_CAR_INSURANCE,
        EXAMPLES,
        ADDITIONAL_GUARDRAILS,
    ]
)
```